The editor of a cycling magazine is planning next season's articles and has three questions. What phrases do readers search for? Which other sites link to the magazine? How are rival publications doing?

According to its Claude marketplace listing, the SEO by Markifact plugin handles this kind of research through Markifact's SEO MCP, the component that carries out the plugin's work. The listing says it "researches keywords, backlinks and competitors with Semrush, Ahrefs or DataForSEO." Keywords are the phrases people search for, backlinks are links from other sites, and competitors would here be the rival publications, so each of the editor's questions corresponds to one research area. The listing names the three services as alternatives, joined by "or": Semrush, Ahrefs or DataForSEO.